A build engineer, Amara, maintains a script that captures what Claude Code prints and feeds it to another program. A colleague mentions that the command-line messages look different after an update, and she worries the script will stop parsing them.

The change came in Claude Code 2.1.326, and it affects output shown on a terminal. There, `claude plugin`, `mcp`, `update`, `doctor` and `auth logout` now mark success, failure and warnings the same way, so a person reading the screen sees one convention across all five commands. Piped output keeps its old form. Because Amara's script receives the output through a pipe, it gets the format it was written for, while her colleague, running the same commands by hand, sees the new consistent marks.